**Why an LBO sensitivity grid is 5×5 or 7×7**

A true center cell is guaranteed when a grid has an odd number of rows and columns, and a sensitivity table in a leveraged buyout model needs one to hold the base case. For that reason 5×5 or 7×7 is used, never 4×4 or 6×6. Bold font and the medium-blue fill `#BDD7EE` mark the middle cell so the base case is visually anchored. The rule is part of lbo-model, Anthropic's skill in the model-builder agent plugin of its financial-services repository on GitHub.